**A one-page overview and a close packet for the accountant**

Owners who want a single page showing cash, sales, pipeline, their calendar, and the one matter most in need of their attention get it in the Claude for Small Business plugin by running `/monday-brief`. A different job is closing the books: checking them against the payment processors and handing the accountant a written close packet. The plugin's command for that reconciliation and packet is `/close-month`.